# Which access key fits? A guide for third-party Claude Desktop administrators

Four settings that were added, documented or changed in Claude Desktop v5.11492.0 (2026-11-12) limit access in third-party (3P) deployments, which use the organization's own model provider. Each one governs something different.

**To decide which files leave a remote machine,** look at `remoteFileDownloads`, which was added in beta. It controls what users can download from an SSH host or WSL in Code sessions. If documents, images and small text files are the right set, leave it unset, since that is the unset behavior. Before putting it in an MDM profile, read its help, because devices can lose settings or WSL sessions.

**To decide which folders sessions reach on a Windows SSH host,** review `allowedWorkspaceFolders`. From this version, sessions and Claude's file tools refused a junction or folder link inside an allowed folder when it led outside the list. Where people still need such a link, add its destination folder.

**To keep labeled Microsoft 365 content out,** use `sensitivityLabels`, which this release added to the configuration reference. It belongs on the built-in Microsoft 365 entry of `managedMcpServers` and blocks OneDrive files, SharePoint files and Outlook email that carry the Microsoft Purview labels you list. Update devices first, because a version older than 5.1231.0 blocks only files, or nothing at all.

**To decide which organizations can use Claude Console sign-in,** turn on `enforceConsoleSignInOrgList`, which can be set only in a device profile. With it on and `forceLoginOrgUUID` set, only listed organizations get in, so add your Console organization's ID beforehand. With the key off or unset, unlisted organizations keep working and produce a log warning, and the previously announced block does not apply without it.